**Three kinds of bad tool input, three responses**

Before changing a Claude API tool definition, identify how the input went wrong. A value that isn't in the enum calls for a shorter enum or for sample inputs that show valid choices. A parameter that the schema never declared calls for strict mode. A value of the wrong type can be addressed by either strict mode or sample inputs. Sample inputs are supplied as `input_examples`, and strict mode is turned on with `strict: true`, provided the schema is in the supported subset.